Two teachers, Ana and Joel, will co-lead a workshop and want to know how their preparation course is laid out so that they can plan their study time. They are using AI Fluency for pK-12 Train the Trainer on Claude Academy.

The course has two parts and four lessons in total. Welcome is 1 lesson about moving from learner to trainer: what it means to facilitate AI fluency for colleagues, and how the course prepares an educator to lead the workshop. The second part, pK-12 Train the Trainer Kit, has 3 lessons and covers how to use the kit, the slide deck with its facilitator guide, and the learner workbook. Ana and Joel can take Welcome together, then find the deck, guide and workbook in the kit lessons.